A contributor to the Model Context Protocol (MCP) who has never joined an Interest Group can still launch a Working Group or write a proposal (a SEP), since membership is not a prerequisite for either. Backing from a group does have value: consensus reached in a problem-focused Interest Group often makes a good justification for a solution-focused Working Group, and a SEP benefits from citing either kind of group's support. This welcome-but-not-required rule is stated in SEP-1302, created 2025-08-05.